**Auto mode's safety classifier and allowed send tools**

Auto mode's safety classifier checks each of Claude's calls in a Claude Desktop task in Auto mode when a local Microsoft 365 connector send tool, `outlook_delete_event`, `outlook_respond_to_event` or `outlook_set_vacation` is set to `allow` in `toolPolicy`. A call that passes runs without a prompt, so Claude can send an email that nobody has read. A call that doesn't pass is refused. After the classifier refuses several calls in a row, Claude asks the user.